**Five rows, 30 seconds and a modifier key**

To match how native terminals behave, Claude Code 2.1.181 began requiring a modifier key for opening URLs in fullscreen mode: Cmd+click on macOS, or Ctrl+click. Two numbers from that version describe another part of the interface. At most 5 rows are listed, with hints for scrolling, and a subagent that is idle gets hidden automatically after 30 seconds. Those limits apply to the subagent panel.